**Flattening a tool definition into searchable text**

Before a Claude tool definition is embedded as a vector for semantic search, the Claude Cookbook's "Tool search with embeddings" recipe writes it out as readable lines in Python. The name and description always appear, each formatted by its own f-string. Parameters appear only if the `input_schema` has properties, and each one follows a third pattern:

```python
f"Tool: {tool['name']}"
f"Description: {tool['description']}"
f"{param_name} ({param_type}): {param_desc}"
```

Parameter entries are separated by commas on one line beginning `Parameters: `, and newlines separate the lines. The function that assembles this string is `tool_to_text(tool)`.